Three versions of the same spec are circulating in Ravi's squad as attachments, and a developer built from the wrong one last week. Ravi, the squad's product designer, knows that a spec goes out of date the moment someone replies in the channel.

He can ask Claude Cowork to publish the spec as an artifact, which gives the cross-functional team one link. An example prompt:

```
Publish that spec as an artifact for the squad. Keep a "decisions changed since last version" section at the top.
```

The section at the top shows readers what has changed. To refresh the artifact, Ravi re-runs the skill that produces the spec, such as /design-handoff from the Design plugin, or schedules it to refresh.